**A customer is linked with only `billing:attribution`. If I send them to approve the same scope again, do I have to update the connection ID in our database?**

You don't. With Claude Platform Linked billing (beta), when the existing connection has the `billing:attribution` scope and the customer approves `billing:attribution` once more, the code exchange responds with the connection ID you already had, together with a new access token. The thing to save is that new access token.

This is also how you recover when a code exchange for `billing:attribution` alone timed out but the customer did get linked. You never received the response, so a repeat approval with that same scope gives you the connection ID and a new access token.